A live-captioning tutor shows Claude's answer on screen token by token while tools fetch dictionary entries. The developer finds that the loop helper in their SDK does not support per-token streaming, and the product depends on it.

That helper is the Claude API's SDK tool runner (beta), normally the default for custom-tool agents. When it does not expose the control you need, a manual agentic loop is the right choice. Three examples qualify:

- a custom transport for the requests,
- request shapes that the SDK cannot build,
- per-token streaming on an SDK whose runner does not support it.

The tutor falls under the third. Its own code loops while `stop_reason` is `tool_use` or `pause_turn` (also `compaction` if `pause_after_compaction` is set), runs tools only at `tool_use`, appends the full `response.content`, and gives each `tool_result` the matching `tool_use_id`.